**Four merge-queue patterns compared**

The correlation table in the On-Call Kit's example merge-queue triage reference (GitHub repository anthropics/oncall-kit, fictional content) has four rows. Each pairs two observations with what they usually mean, a response, and provenance, meaning the number of sightings and the incident IDs.

| Observation | Together with | Usual meaning | Response | Provenance |
|---|---|---|---|---|
| Depth growing, throughput near zero | Head PR failing the same required check repeatedly | Stuck head | Propose evicting the head PR; a human acts | 3×: INC-104, INC-116, INC-126 |
| Wait time elevated across the board | Runner queue age also elevated | Capacity | Load `runner-infra.md`; don't tune the queue | 2×: INC-109, INC-121 |
| Queue drains, target branch doesn't advance | Post-merge pipeline failing | Stall is downstream | Investigate the target branch's pipeline as its own incident | 1×: INC-130 |
| One PR evicted repeatedly | Its base racing a high-merge-rate window | Rebase churn | Suggest the author merge during a quieter window | 1×, unverified: INC-119 |

Here the head is the pull request (PR) in first position, and depth is the number of PRs waiting. The rows differ in where they place the problem. A stuck head is one PR posing as a systemic stall, and depth should drain at the usual rate once it is removed. The capacity row routes the problem to runner-infra. In the downstream row the queue did its job. Rebase churn, in which a PR keeps going stale mid-flight, is not an infrastructure incident.

The rows also differ in how much evidence backs them, from three sightings down to one flagged "unverified". The same reference tells the reader to consult `lessons.md` entries tagged `#merge-queue` for known causes before forming theories.